The Shortcut plugin for Claude has three deletion tools on its Claude marketplace listing:

```
delete_epic
delete_iteration
delete_workspace_token
```

The first two are named for Shortcut planning items, an epic and an iteration. The third is named for a workspace token. These are the only tools in the listed set whose names begin with `delete_`.